**The "Common Issues" sample in Anthropic's skills guide**

"Common Issues" is the heading of a sample that Anthropic's "The Complete Guide to Building Skills for Claude" uses to illustrate error handling in skill instructions. It deals with a failed connection to an MCP server, the kind of server that provides a skill's workflow with tool access, and gives three steps for the "Connection refused" error:

```markdown
## Common Issues

### MCP Connection Failed
If you see "Connection refused":
1. Verify MCP server is running: Check Settings > Extensions
2. Confirm API key is valid
3. Try reconnecting: Settings > Extensions > [Your Service] > Reconnect
```